# How to test a Claude plugin on claude.ai and in Cowork

A Claude plugin is a folder that packages skills, MCP connectors, commands, and agents so that people add them together. Claude Code, claude.ai, and Cowork don't all load the same components, so a plugin needs a test on every surface where its users will work. For claude.ai and Cowork, that test starts with uploading the plugin to your own account.

1. **Make a zip of the plugin folder.** Two layouts are accepted. The archive can contain the plugin folder as its only top-level entry, or it can contain the folder's contents directly.
2. **Upload the zip.** Open your plugins page at https://claude.ai/customize/plugins/yours, select **Add > Upload plugin**, and choose the file. The plugin now appears on your own account.
3. **Check the skills.** Start a chat and ask Claude which skills it has from plugins.
4. **Check the connector.** Open the plugin from your plugins page, find **Connectors**, and add or connect the bundled connector. A remote MCP server declared in `.mcp.json` works only after this step. On Team and Enterprise plans, an Owner adds the connector for the organization, and members then connect with their own account.
5. **Check the agents, if the plugin has any.** Start a Cowork task and confirm that they load.

Step 2 can fail with this message:

```
plugin.json must be at .claude-plugin/plugin.json at the zip root (or inside a single top-level directory)
```

It has two possible causes. Either the manifest, `plugin.json`, is nested more than one folder deep, or the archive holds other files beside the plugin folder. Rebuild the zip in one of the two accepted layouts and upload it again.